A team that wants only the people working on one repository to use certain Claude Code plugins doesn't need an organization-wide policy. The repository's own `.claude/settings.json` can hold the requirement: `extraKnownMarketplaces` declares the catalog the plugins come from, and `enabledPlugins` lists the plugins. Folder trust is the condition to watch. When a contributor hasn't trusted the folder, the `extraKnownMarketplaces` entries are ignored, and nothing tells the contributor that this happened.